**Gagan Bhat and Isabella He on Claude Managed Agents**

Two Members of Technical Staff on Anthropic's Applied AI team, Gagan Bhat and Isabella He, wrote an account of why Anthropic built its composable APIs for production-grade agents and how customers such as Notion, Rakuten and Sentry use them. Their piece also thanks Hema Thanki, Jess Yan and Molly Vorwerck for contributions. It appears on claude.com under the title "The evolution of agentic surfaces: building with Claude Managed Agents."